"Anthropic could not assume the verify role" opens the first failed check's message in **Test setup** for Enterprise Frontier Safeguards (beta) customer-owned storage on Amazon S3. One thing to check is whether you ran the command from the Claude Console's **Connect storage** dialog exactly as shown. If the value you changed in that command was the bucket name, the step to take is to tell your Anthropic account team.